After an acquisition, an online craft marketplace owns a PHP storefront, a Ruby seller portal, and a Rust search indexer. One engineer is asked to give all three access to Claude through the company's AWS account and wants to avoid writing request signing three times.

Claude Platform on AWS has an SDK client, currently in beta, for each of these languages. It performs SigV4 signing, builds the base URL from the region, and sends the `anthropic-workspace-id` header.

PHP uses `Anthropic\Aws\Client`:

```bash
composer require anthropic-ai/sdk aws/aws-sdk-php
```

Ruby uses `Anthropic::AWSClient`:

```bash
gem install anthropic aws-sdk-core
```

Rust uses `aws::Client` and takes two commands, the first of which turns on the `aws` feature:

```bash
cargo add anthropic --features aws
cargo add tokio --features macros,rt-multi-thread
```